**One-time request or standing guidance?**

An online furniture shop gives Claude two sorts of direction. On Monday a merchandiser asks for a single sale banner in a playful tone. Every day, in separate conversations, staff also retype the shop's rules for product listings: dimension order, material names, banned adjectives.

The two belong in different places on Claude Platform. The banner request suits a prompt, which is a conversation-level instruction for a one-off task. The listing rules suit Agent Skills, which are reusable, filesystem-based resources that load on demand. After the developer saves the rules as a Skill and makes it available, nobody has to repeat that guidance across conversations. Claude, on a supported model such as `claude-sonnet-5`, brings in the Skill's instructions when a request matches its description, and conversations about other matters carry only the Skill's name and description.